**What kind of Okta app do I create for a backend job that calls the Claude API, and what else needs configuring in Okta?**

For Workload Identity Federation, create a new app integration of type **API Services** (OIDC, machine-to-machine) in the Okta Admin Console. Write down the Client ID that Okta generates, since it becomes the `sub` claim of the job's `client_credentials` tokens and your Anthropic federation rule can match on it.

Next comes the authorization server. Either configure the default one or create a new custom authorization server. Give it an audience (`https://api.anthropic.com`), a scope such as `anthropic.access`, an access policy that lets the app request that scope, and any custom claims you want to match on. Exact navigation depends on your Okta org configuration and admin console version.